**Worked example: a macOS developer's first session with Claude Code 2.1.323**

A developer on a Mac updates to Claude Code 2.1.323, Anthropic's agentic coding tool, and opens a freshly cloned project in VS Code. Here is what the release changes along the way.

*Opening the folder.* She hasn't trusted this folder, so the extension shows a Claude Code trust prompt before the first session. If she declines, the folder's settings and MCP servers stay unused.

*Running a command.* Claude Code starts a Bash command. While it runs, its live output appears in the chat under the command's card. A PowerShell command would be displayed in the same way.

*Inspecting processes.* A later command runs `lsof` inside the Bash sandbox. The result may be thinner than she expects, because 2.1.323 changed the macOS sandbox so that `lsof` and similar tools may show less about processes a command did not start.

*Picking up a web session.* She opens a Claude Code on the web session in this folder, where Claude Code's sandbox is on. The extension does not switch to the session's branch for her, which it did before this release, and the dialog says why.

*Using computer use.* Later she works with computer use on the same Mac. A key chord that holds Space with Control or Option is refused. As of 2.1.323, computer use on macOS also refuses more system shortcuts that need her grant.